An admin evaluating the Enterprise plan beta of the unified Claude model router can answer four questions in one place. Changes in per-member usage and spend since launch fall under Cost. Weekly shares of members and chats on Auto fall under Adoption. Model mix compares chats on Opus, Sonnet, Haiku, and other models with the 30 days before Auto and separates Auto's picks from members' own. Summarized results of the optional end-user survey on Auto's performance fall under Member feedback. All four appear on the "Auto model" page in Analytics, for organizations where Analytics for Auto is available.